**He said no once, and now he wants the key**

When Omar first launched Claude Code, it asked whether to use the `ANTHROPIC_API_KEY` in his shell, and he declined. Weeks later he wants that key for a consulting project, but the question never comes back. Oddly, his scripted runs have been using the key all along.

Both observations match how Claude Code treats the variable. In interactive mode, it prompts once to approve or decline the key and remembers the answer. To change his answer, Omar opens the settings at the Claude Code prompt:

```text
/config
```

There he switches the "Use custom API key" toggle. The toggle appears only while `ANTHROPIC_API_KEY` is set in his environment, so it is missing from a shell without the variable. In non-interactive mode, started with `-p`, Claude Code always uses the key when it is present, which explains his scripts.